`plugin_name_taken` on a resent create shows that the name is in use, and it does not show who took it. In the Claude Platform Plugins API, follow the `409` by getting the plugin whose ID is in `details.plugin_id`. Go on with that plugin only if it is yours and its `created_at` is not earlier than your first attempt. When you compare the times, allow for a difference between your clock and the server's.